Linking a personal GitHub Enterprise account to Claude, for a self-managed GitHub Enterprise Server instance on a Team or Enterprise plan, can be done in two places. An Owner may open **Organization settings > Git providers**, go to the GitHub section, click **Connect** or **Add organization**, pick the instance's hostname from the **GitHub instance** dropdown, and finish with **Connect**. The other route is to choose the instance's connect option in the repository picker on claude.ai/code.